**Briefing: the tools and conditions of Plus AI MCP**

*What it is.* The Claude marketplace lists Plus AI MCP as a plugin through which users build and revise professional PowerPoint presentations with Plus AI directly from Claude. According to its listing, Plus AI is an AI agent and a set of tools intended for professional presentation makers.

*What it exposes.* The plugin provides seven tools. Grouped here by the words in their names, they are:

| Group | Tool names |
|---|---|
| Names containing "agent" | `create_presentation_with_agent`, `continue_presentation_agent_session`, `get_presentation_agent_session` |
| Other presentation tools | `create_presentation`, `open_presentation` |
| Names containing "file" | `list_files`, `upload_file` |

Two of the seven names begin with `create_presentation`, one with the suffix `_with_agent` and one without it. Two others end in `presentation_agent_session`.

*What it can reach.* PowerPoint files already stored in a user's Plus AI workspace are available to the plugin, which can find them and put them to use. It can also show slide previews, subject to one condition: the Claude interface in use must be a compatible one.

*What it requires.* A user begins by connecting a Plus AI account. Two further conditions apply to presentation creation and to presentation editing alike. The account must have eligible access, and the work draws on the user's Plus AI credits.